**Questions and answers: making a Claude application respond faster**

*Is speed the only thing to optimize?*
No. Picking a Claude model involves three criteria: capabilities, speed, and cost. Capabilities are the features your application needs. Speed is how quickly the model has to respond inside your application. Cost is your budget, counted for development as well as production usage. Consider any speed improvement alongside the other two criteria.

*Which Claude model has the lowest latency?*
Claude Haiku 5.5 is the suggested starting point when you need the lowest latency and price. Typical uses are real-time applications, high-volume intelligent processing, subagent tasks, and cost-sensitive deployments that still need strong reasoning.

*Can I get faster output without leaving my current model?*
There are two options, and each depends on what your model supports. One is fast mode. The other is the effort parameter.

*What does fast mode give me?*
Fast mode raises output speed by up to 2.5x. It comes with two conditions: it is billed at premium pricing, and it works only on supported models. The 2.5x figure is an upper bound.

*What does effort do?*
Effort is a parameter that trades intelligence for speed and cost. Several Claude models support it, so confirm that yours is one of them. Tuning effort often works better than switching models.

*Which effort level should I set first?*
Begin at the recommended effort level for your model. Then run your evals, the tests that measure quality on your own use case, and adjust the level according to the results.

*How do the two options differ in what I give up?*
With fast mode you pay a premium price for higher output speed. With a lower effort level you give up some intelligence in exchange for speed and cost savings.